**There's a pile of `request completed` entries in my `mcp-proxy` output. Which field tells me which one belongs to the connector I just tested? This is a Claude Enterprise MCP tunnel on Docker Compose.**

Use `request_host`. The entry you want in the log of `mcp-proxy`, the tunnel stack's proxy, has your connector's hostname in that field. A connector URL joins the route name, the tunnel domain and the MCP server's path. For `https://docs.abc123.tunnel.anthropic.com/mcp`, the hostname to look for is `docs.abc123.tunnel.anthropic.com`.

List the recent entries within 2 minutes of the tool call:

```bash
docker compose logs --since 2m mcp-proxy | grep "request completed"
```

Once you have the matching line, read its `status` for your MCP server's response.